Because social proof drives AI adoption faster than top-down mandates, according to Anthropic, employees should be able to watch their peers get results through Slack channels, newsletters and all-hands segments. Executives should get an update every month on breakthrough applications, adoption metrics and the return-on-investment calculations that justify further spending. Anthropic's Enterprise AI Transformation Guide recommends both practices under its advice to structure regular "wins reporting."